**OpenTelemetry for local Claude Code and Cowork**

OpenTelemetry sends events from local Claude Code and Cowork sessions to an organization's own tools. Under the unified HIPAA configuration on Enterprise plans, the exported data isn't covered by the Business Associate Agreement (BAA) with Anthropic. By default, Cowork events include prompts, responses, and tool inputs, which may contain protected health information (PHI). The organization's IT team can turn this content off on each computer.